# Reference card: where Claude Opus 4.x models work as advisors

In the Claude advisor tool (beta, tool type `advisor_20260301`), an executor model performs the task and an advisor model supplies strategic guidance. This card shows which of several executors will take Claude Opus 4.8 (`claude-opus-4-8`), Opus 4.7 (`claude-opus-4-7`) or Opus 4.6 (`claude-opus-4-6`) in the advisor role.

| Executor | Opus 4.8 or 4.7 as advisor | Opus 4.6 as advisor |
| --- | --- | --- |
| Claude Sonnet 5.5 | No | No |
| Claude Opus 4.8, Claude Opus 4.7 | Yes | No |
| Claude Haiku 5.5, Claude Sonnet 5 | Yes | No |
| Claude Opus 4.6 | Yes | Yes |
| Claude Sonnet 4.6 | Yes | Yes |

Every executor in the table also accepts nine common advisors: Mythos and Fable in versions 5.2, 5.1 and 5, plus Opus 5.6, Opus 5.5 and Opus 5. The Sonnet and Haiku options differ by row:

- **Sonnet 5.5** adds Sonnet 5.6 (`claude-sonnet-5-6`) and Sonnet 5.5 (`claude-sonnet-5-5`).
- **Opus 4.8 and Opus 4.7** add the same two Sonnet models. Sonnet 5 and Haiku 5.5 are refused.
- **Haiku 5.5 and Sonnet 5** add Sonnet 5.6, 5.5 and 5 and Haiku 5.5 (`claude-haiku-5-5`). Sonnet 4.6 is refused.
- **Opus 4.6** adds Sonnet 5.6, 5.5 and 5 and Haiku 5.5, and it also refuses Sonnet 4.6.
- **Sonnet 4.6** adds Sonnet 5.6, 5.5, 5 and 4.6 (`claude-sonnet-4-6`) and Haiku 5.5, which brings its total to 17 advisors.